The host server, and not the agent, opens pull requests in the Sentry autofix quickstart from anthropics/claude-quickstarts. The token for the GitHub REST call, the target repository, the base, and the line naming the Sentry issue, such as `Fixes SHOP-1A`, all come from the host. The agent contributes only `branch`, `title` and `body`, sent in an `agent.custom_tool_use` event, and it receives a `user.custom_tool_result` carrying the PR URL or an error. The Claude Managed Agents custom tool that carries this exchange is named `open_pull_request`.